**Our HubSpot portal has custom properties, custom pipelines and custom object types. I assume the HubSpot integration for Claude has tools for those, not just the standard fields?**

That assumption holds. The HubSpot integration's tool list in the Claude marketplace includes a tool for each of the three: `manage_custom_properties`, `manage_custom_pipelines` and `manage_custom_object_types`. It also includes three tools concerned with the schema and properties more generally: `discover_hubspot_schema`, `get_properties` and `search_properties`. Together these six make up the schema and property portion of the tool list, separate from record tools such as `get_crm_objects` and `search_crm_objects`.